**Left a Rails console open over lunch, signed in through `ant auth login`. Now Claude calls fail with an authentication error. Do I lose my session state fixing it?**

You can keep the console running. The likely cause is an expired token: `ant auth login` stores an access token, and the Anthropic Ruby SDK doesn't renew it. Once the token expires, requests fail with an authentication error. Renew it from another terminal:

```bash
ant auth print-credentials --access-token > /dev/null
```

The command renews and saves the token if it has expired or expires within 2 minutes. The Ruby SDK reads the new token on its next request, so retrying the call in the same console is enough and no restart is needed. Should the command warn that it couldn't renew the token, run `ant auth login` again.